**Glossary: token and limit terms for the Claude Messages API**

**RPM, ITPM, OTPM.** Requests per minute, input tokens per minute, and output tokens per minute. The Messages API applies all three to each model class. Exceeding any single one returns a 429 error that says which rate limit was crossed.

**ITPM accounting.** The API estimates input when a request starts, then corrects the estimate during the request to match the input tokens actually used. The default ITPM limits count only uncached input.

**OTPM accounting.** Output is counted in real time, and only tokens that the model generates are included.

**`max_tokens`.** A request parameter, spelled `maxTokens` in Java and PHP and `MaxTokens` in C# and Go. Because OTPM counts generated tokens, a higher value has no rate limit downside.

**`input_tokens`.** The tokens that come after the last cache breakpoint in the prompt. They count toward ITPM. With prompt caching the number is typically far below the true input size: a 200k-token cached document followed by a 50-token question shows `input_tokens: 50`, although 200,050 tokens went in.

**`cache_creation_input_tokens`.** Tokens being written to the prompt cache. They count toward ITPM.

**`cache_read_input_tokens`.** Tokens read from the prompt cache. They do not count toward the default ITPM limit, and that exclusion makes the limit effectively higher than its number suggests.

**Total input.** The sum of the three input fields:

```text
total_input_tokens = cache_read_input_tokens + cache_creation_input_tokens + input_tokens
```

**Rate-limited input.** The smaller sum, `input_tokens` + `cache_creation_input_tokens`. In the document example, when all 200k tokens are read from the cache, just 50 tokens are charged against ITPM.